**Picking a language for built-in Claude refusal retries**

A team that wants its SDK to resend refused Claude requests (responses with `stop_reason: "refusal"`) to a fallback model can build in Ruby, PHP, Java, Go, C#, TypeScript or Python. Building in Rust, or scripting with the `ant` CLI, means working without that help, since neither one includes it. The feature that those seven SDKs share is the client-side refusal fallback middleware, which is in beta.